At a small games studio, the lead programmer offers his own GitLab token so that Claude can triage bug reports. The studio's producer, Mei, sees two problems: Claude's comments would look like his, and cutting Claude off later would mean meddling with his account.

For Claude Tag's GitLab connector, a dedicated service account solves both. It is a GitLab identity that exists only for Claude, so Claude's GitLab activity is attributed to a single identity the studio controls. Mei decides which groups and projects Claude can reach by granting that account membership, the same way she would for a new hire. She can revoke or rescope it at any time without touching anyone else's access.

GitLab Premium and Ultimate offer service accounts. On other tiers, a regular user treated as a bot seat works the same way.